Shutting every file and batch route on a Claude Platform on AWS workspace takes more than stopping uploads and new batches. For files, the IAM Deny needs `aws-external-anthropic:GetFile`, `aws-external-anthropic:ListFiles` and `aws-external-anthropic:DeleteFile` beside `CreateFile`. For batches, it needs `aws-external-anthropic:GetBatchInference`, `aws-external-anthropic:ListBatchInferences`, `aws-external-anthropic:CancelBatchInference` and `aws-external-anthropic:DeleteBatchInference` beside `CreateBatchInference`. Denying all nine on the workspace ARN gives the complete lockdown, the right choice where files and batches must never be held. An Allow policy is still required for inference, since denies grant no access.